**Can the unified metrics object get me a continuous series?**

*I know `connectors_used_count` in `cowork_metrics` has a break in November 2026. I assume `chat_cowork_unified_metrics.sessions` is newer and clean, so I'll chart that from Claude Enterprise Analytics API user activity instead.*

Both objects have the same break. `connectors_used_count` counts successful connector calls made in Cowork cloud sessions, meaning sessions that run in Anthropic-managed environments instead of on the user's machine. For dates before November 9, 2026, it omits most of those calls, whether you read it from `cowork_metrics` or from `chat_cowork_unified_metrics.sessions`. The earlier days are not restated. If your organization runs Cowork in the cloud, the count steps up on November 9 even when behavior is unchanged. Treat the two periods as separate series, and don't compare a total from one side with a total from the other.